# Worked example: labeling the results of one async test run

This example follows a coding agent built on the Claude Messages API with Claude Opus 5.5, a model that supports the stable async tools feature. The agent has a custom tool that runs a test suite for several minutes.

**The call.** Claude requests the test tool with a `tool_use` block.

**Result A.** The application launches the tests and, in the `user` message right after the call, sends a `tool_result` block with `status: "running"`. Its position makes it the *first result*. Its status makes it a *running result*, which leaves the call open. A call whose first result is a running result is an *async call*, so this call now qualifies.

**The interval.** While the tests run, Claude is free to use the agent's other tools, explain to the user what is in progress, and respond to the user's next message.

**Result B.** Partway through, the application sends another `tool_result` block for the same call, again with `status: "running"`. Any result after the first is a *late result*, and a late result that is also a running result is a *progress update*. The call stays open.

**Result C.** The tests finish, and the application sends the outcome in a `tool_result` block that doesn't have the running status. That makes it a *final result*, which ends the call. Claude can then answer with the outcome.

| Result | Timing | Kind | Effect on the call |
| --- | --- | --- | --- |
| A | First | Running | Leaves it open |
| B | Late | Running (progress update) | Leaves it open |
| C | Late | Final | Ends it |

The call counts as running until result C is in `messages`, even if the tests have already finished on the application's side.